**The `BetaTunnelToken` object**

`BetaTunnelToken` is the object returned by Reveal Tunnel Token (`POST /v1/tunnels/{tunnel_id}/reveal_token`) in the Claude API's Tunnels API. It represents a tunnel's connector token and has three fields: `type`, which is always `"tunnel_token"`, plus the strings `id` and `tunnel_token`. A 200 response looks like this:

```json
{
  "id": "id",
  "tunnel_token": "tunnel_token",
  "type": "tunnel_token"
}
```

The `tunnel_token` value is a credential. The Tunnels API is in research preview, requires `anthropic-beta: mcp-tunnels-2026-06-22`, and may change without a deprecation period.